**Model selection on Lindy**

Lindy, an AI agent automation platform, sets Claude as its default large language model (LLM) but lets customers select alternative LLMs. Customers rarely do so. In Anthropic's case study, Lindy Head of Engineering Luiz Scheidegger said: "Almost no one overrides the default LLM." He added: "The vast majority of all model calls on the platform are for Claude."